# Comparison: records that need a switch and records that don't, in the Enterprise Admin Console

In a Claude Desktop deployment managed with the Enterprise Admin Console, some of what Anthropic stores comes with having a Claude organization, while other records depend on an administrator's choice. Three examples show the difference.

**Stored as part of the organization: accounts and settings.** Anthropic keeps each user's name and work email, group membership, and administrator roles. Join requests and invitations are kept as well, including the email address and role of the person invited. **Organization settings** beyond the Claude Desktop configuration are also held, for example the organization's name and logo, allowed email domains, how people can join, IP allowlist, session length, help contact's name and email address, and single sign-on and SCIM connections.

**Dependent on one switch: the Compliance API's Activity Feed.** The feed holds events such as Claude sign-ins, role changes, and saves of the Claude Desktop configuration and permission policies. An event is stored if it happens while the **Compliance API** switch is on, and it can include the email addresses of the people involved and the IP address and user agent of whoever acted. Events recorded earlier survive when the switch is turned off.

**Dependent on two settings: Claude Code settings downloads.** When Claude Code running outside Claude Desktop downloads settings, Anthropic records the user's Claude account ID, the time, and the Claude Code version, but only if both conditions hold:

- The **Report desktop usage to this organization** switch on the **Telemetry & updates** page is on.
- The user is allowed to sign in from Claude Code.

Both settings start off. Each download record has a retention period of 365 days.